Aggregating many single-case audits of a Claude eval works because each auditing model call replies in the same structured shape. Every issue type has an entry of this form:

```
{"flagged": bool, "reason": "..."}
```

Grouping these entries by issue type shows the leading problems, and the identifiers supply example cases for each one. In the auditor's JSON, the entries sit in the `flags` object keyed by flag name, the identifier is `case_id`, and the verdict of `"ok"`, `"review"` or `"broken"` is stored in `overall`.